**Q: Why on earth would Capitec put just one engineer on rebuilding internet banking?**

The single engineer was the point of the experiment. Capitec is an app-first bank, so internet banking is its second digital channel. Every year the South African bank resolved to fix it and never found the people. Anthropic's case study says Capitec then decided to prioritize the rebuild and made it one of its six AI experiments, with one condition attached: a single engineer would do it with Claude Code. The bank set that condition so it could learn what one person and a coding agent could do together.